ZDR (Zero Data Retention) does not cover Claude Managed Agents, the beta product for running Claude in sessions from a reusable agent configuration. The single exception is self-hosted Managed Agents under Legacy ZDR. A session in this product is a stateful resource, and its transcript persists until you delete it.